Claude Fable 5 (`claude-fable-5`) and Claude Mythos 5 (`claude-mythos-5`) had their access restored by Anthropic on July 1, 2026. The restoration covered both models on the same date. Anthropic published a statement with more information at https://www.anthropic.com/news/redeploying-fable-5. The two models had originally launched together on June 9, 2026, with Claude Mythos 5 offered to Project Glasswing participants.